A wrapped MCP tool in Claude Managed Agents (beta) is an MCP server tool declared as a custom tool and served by a self-hosted sandbox worker. Its name, description, and results enter the model's context like those of any other tool. They are untrusted input that can influence how the agent uses its other tools, including `bash` on the worker host. Wrap only servers you operate or trust, and declare only the tools you intend the agent to use.